Claude Sonnet 4 gained support for up to 1 million tokens of context on the Anthropic API, as Anthropic announced on August 12, 2025. Context here means the material, measured in tokens, that the model can work with in a single request. Anthropic described the new limit as a 5x increase over the model's earlier context window. The announcement was titled "Claude Sonnet 4 now supports 1M tokens of context."